Roughly 195k fewer words fit in a million tokens than before: about 555k instead of about 750k. Anyone sizing a document by character count can use the matching figure of 2.5M Unicode characters per 1M tokens. The higher word count belongs to Claude models that came before Claude Opus 4.7, the model that introduced the current Claude tokenizer. Anthropic also gives 200k tokens as approximately 150k words.